**Q: One of my `claude-fable-5-1` turns hit `max_tokens` and came back with a resumption token. The follow-up isn't urgent, so I'd like to drop it into tonight's batch prediction job. I'm on Claude Models on Google Cloud (Google managed). Any problem?**

That won't work. With Resumable Messages (beta), continuing a paused turn means sending its resumption token, and a request in a Google Cloud batch prediction job can't send one. Such a request doesn't get a token back either. Send the resuming request outside the batch job, from the Google Cloud project that received the token, since the project defines the token's scope on this platform. Don't let it wait too long: the token expires 24 hours after the response that returned it.